**Q: Catalyst-calendar skill: what's the process, start to finish?**

It runs in five steps. The catalyst-calendar skill in the anthropics/financial-services repository begins by defining the coverage universe, meaning the companies, sector focus and time horizon to track. Second, it gathers catalysts, identifying upcoming events for each company. The third step arranges those events in a calendar view, a table with dates, event types and impact ratings. Step four is a weekly preview, a forward-looking summary generated each week. The fifth and last step produces the output: an Excel workbook, a markdown note and, optionally, an integration with Google Calendar.